A streamed Claude API response sometimes begins with seconds of silence even though streaming is on. This can happen when the model thinks first: the answer text comes after the thinking, so the stream may have nothing to show at the start. To control what the user receives during that stretch, a developer sets the `display` field on the thinking configuration, which determines what streams while thinking is under way.